**Asking who can fix the problem**

A wrong hour format, an office holiday and an API outage all make a room booking tool fail, yet they differ in who can resolve them. Claude can correct the hour itself. Only the person using Claude can pick another day. Neither of them can repair the outage. Sorting failures by these three common answers helps a developer choose what an MCP (Model Context Protocol) tool's error message should tell Claude to do. The goal is a specific next step in the message, which Anthropic's guide to writing tools recommends.